Turning streaming off doesn't recover a summary for reasoning that Claude Opus 5.6 or Claude Sonnet 5.6 never finished. Three kinds of event can cut the reasoning off on the Claude API: a refusal, an error, and a limit, of which `max_tokens` is an example. In each case the `thinking` block has no summary, in streamed and non-streamed responses alike. This applies to summaries that don't stream, which these two models deliver only after a block's reasoning has ended.